The Files API in the Anthropic API works in three steps. First, the developer uploads a file, such as an image, a PDF or a text file, using a separate API call. Second, that call returns a file metadata object containing a unique file ID. Third, future messages to Claude reference the file ID instead of carrying the raw file data. When the file is an image, its ID is placed in an image block within the message.